**Doesn't `/review-fi-portfolio` lay out the projected cashflows month by month?**

No, the aggregation is quarterly. The `/review-fi-portfolio` command belongs to the LSEG Financial Analytics Plugin in Anthropic's anthropics/financial-services repository, and its cashflow step tells Claude to call the `yieldbook_cashflow` tool for each bond in the portfolio. Claude then aggregates those results into a quarterly cashflow waterfall, a period-by-period view of the portfolio's projected cashflows. The same step asks Claude to flag periods with concentrated maturities, meaning periods in which maturities bunch together. This is the fourth of the command's seven steps, and the waterfall goes into the final report.